The API Selection Guide in the team-chat skill of the partner-built Zoom plugin (anthropics/knowledge-work-plugins) closes with separate three-step paths for Zoom's two chat APIs. For the Team Chat API, which posts as a user, the steps are Environment Setup to get credentials, OAuth Setup to implement the OAuth flow, and Send Message to send a first message. For the Chatbot API, which posts as a bot, they are Environment Setup to get credentials including the Bot JID, Chatbot Setup to build a first bot, and Webhook Architecture to understand webhook events.